**Using a new API field before the SDK has it**

*I believed unknown JSON properties get thrown away when the Anthropic Go SDK decodes a response, so I'd have to wait for an SDK release to read a new Claude API field. True?*

Not true. Each response struct has a `JSON` metadata field, and its `ExtraFields` map collects every property of the JSON response that the struct doesn't declare. The map key is the property's JSON name, and the value is a `respjson.Field` whose `.Raw()` method returns the raw JSON:

```go
body := res.JSON.ExtraFields["my_unexpected_field"].Raw()
```

Here `res` is the response struct and `my_unexpected_field` stands for the property you're after. Since you receive raw JSON and not a typed Go field, decoding it is up to your code. This is handy for API features that the SDK doesn't cover yet.